**Q: I put `max_uses` and `citations` next to `model` and `max_tokens` in my Claude Messages API request. Wrong place for web fetch settings?**

Yes, they belong inside the tool definition. The Messages API enables web fetch when you add a `web_fetch` tool to the request's `tools`, and settings such as `max_uses`, domain lists, `citations` and `max_content_tokens` all go on that tool. In the Python SDK:

```python
client = anthropic.Anthropic()

response = client.messages.create(
    model="claude-opus-5-6",
    max_tokens=4096,
    messages=[{"role": "user", "content": "Summarize https://example.com/article"}],
    tools=[
        {
            "type": "web_fetch_20250910",
            "name": "web_fetch",
            "max_uses": 5,
            "citations": {"enabled": True},
        }
    ],
)
```

`web_fetch_20250910` is the basic version, and it is the only one that Microsoft Foundry deployments hosted on Azure support.